**Q: Ticket assigned to me: "add prompt caching to our Claude API service." Before I write any code, what do I look at?**

Trace the prompt assembly path. Find the places in your code where `system`, `tools` and `messages` are constructed, and list every input that flows into them.

That inventory lets you classify each input by stability: never changes, changes per session, changes per turn, or changes per request. The classification drives the later work of ordering the content and placing `cache_control` breakpoints. Completeness matters because caching is a prefix match on the exact bytes of the rendered prompt. One overlooked input, say a timestamp interpolated into the system prompt header, makes everything after it uncacheable regardless of markers.